**How month-end-prep uses Zoho Books locale fields**

The month-end-prep skill in Anthropic's small-business plugin tells Claude, in its Zoho Books reference, to read country, currency and fiscal year start from the connector's `get_organization` call at the start of the close. This applies only if the business context does not already carry those values. Claude then uses them for every amount, for the thresholds, and to decide whether Step 9 of the close offers `/tax-prep`. The governing rule lives in the plugin's `shared/currency-and-locale.md`.